Mismatched fields can appear when a team keeps its own eval runner for a Claude application and points the claude-api skill's report builder at the output. Writing a custom adapter for the differently shaped results is possible only with the full report viewer (`build-report.mjs`); the lite builder (`build-report-lite.mjs`) has no such feature. To learn which fields the results are expected to carry, the build-eval workflow consults `shared/evals/report/SCHEMA.md`, which the skill provides as its field reference.